**Claude for M365**

Claude for M365 lets people use Claude inside four Microsoft 365 Office apps: Word, Excel, PowerPoint, and Outlook. Its answers are based on the organization's documents. This is the product for drafting decks, docs, and email within the Office apps, and a typical request it serves is turning a document into a slide deck.